`client.beta().sessions().resources()` is the part of the Anthropic Java SDK that manages the resources of an existing Managed Agents session. A resource is something attached to the session, such as an uploaded file. `add` attaches one, `list` enumerates those present, and `delete` detaches one. The parameter classes `ResourceAddParams` and `ResourceDeleteParams` both come from `com.anthropic.models.beta.sessions.resources`.

```java
import com.anthropic.models.beta.sessions.resources.ResourceAddParams;
import com.anthropic.models.beta.sessions.resources.ResourceDeleteParams;

var resource = client.beta().sessions().resources().add(session.id(), ResourceAddParams.builder()
    .betaManagedAgentsFileResourceParams(BetaManagedAgentsFileResourceParams.builder()
        .fileId(file.id())
        .build())
    .build());

var listed = client.beta().sessions().resources().list(session.id());

client.beta().sessions().resources().delete(resource.id(), ResourceDeleteParams.builder()
    .sessionId(session.id())
    .build());
```